**Q: Our company negotiated its own agreement with Anthropic. For Claude calls through Microsoft Foundry, do I read that or the public terms?**

That depends on whether your agreement covers Foundry. If it does, consult it instead of the standard documents.

If it doesn't, Anthropic's data use terms for these calls are set out in two places:

- Commercial Terms of Service: https://www.anthropic.com/legal/commercial-terms
- Data Processing Addendum: https://www.anthropic.com/legal/data-processing-addendum

The answer is the same for Hosted on Azure and Hosted on Anthropic deployments. Whichever Anthropic document applies to your calls, Microsoft's terms also apply to your use of Foundry, so include those in your reading.